**Q: How many questions do I get from `k12-check-for-understanding`, and are they multiple choice?**

You get 1–3 items. The math reference in Anthropic's skill tells Claude that "one that discriminates beats three that don't." Format depends on the standard's rigor, meaning the kind of mathematical demand it makes. Conceptual items can be multiple choice, multiple select or constructed response (CR, where the student produces the answer), whichever reveals the understanding rather than the computation. For procedural standards, CR is the primary format and at most one item may be multiple choice. Application items are CR, with the student's approach and reasoning visible. An all-multiple-choice set of three is therefore ruled out for a procedural standard.